**Access just came on and sales wants to email customers today saying they have zero data retention with Claude. Is it too early?**

Access being on is only one of four conditions. Before you tell an end customer that zero data retention (ZDR) applies to them on the models your Platform Zero Data Retention terms cover, all of these must be true:

- ZDR access is on.
- You've recorded that the customer is eligible.
- You've marked them as eligible on their user profile.
- You've moved their traffic to the workspace with ZDR.

The last two happen in that order: once access is on, mark the eligible end customers first, and move their traffic afterward.